**Q: Our `chat` and `cowork` costs dropped in the Claude Enterprise cost report while a line called `chat_cowork_unified` appeared. What is it?**

That value is Chat and Cowork unified, meaning Cowork's features inside claude.ai chat. When a member has it turned on, `GET /v1/organizations/analytics/cost_report` reports that member's chat and Cowork usage under `chat_cowork_unified` instead of `chat` or `cowork`. A query filtered to only `chat` and `cowork` therefore misses that usage. You can pass the value in the `products[]` filter, but it is accepted only where Chat and Cowork unified is available.

This is a legacy endpoint for organizations on a Claude Enterprise plan, and it requires an API key with the `read:analytics` scope. New integrations should use `GET /v1/organizations/analytics/cost`.